**The OAuth service behind our MCP server refuses every token request that doesn't include the client secret. Can Claude Desktop cope with that, and what do I fill in?**

It can. For a managed MCP server whose identity provider requires a registered client and also rejects token requests without the secret, set the **OAuth** menu to **Bring your own client**. Register an OAuth client at the provider with the redirect URI `http://127.0.0.1:53280/callback` and obtain its client secret. Fill in **Client ID** and **Authorization server**, and supply the secret through either **Client secret** or **Client secret helper script**. In the Enterprise Admin Console, **Client secret** stores a value only for a Google Desktop app client, so other providers use the helper script, which prints the secret on the device.